Staff at an auto-parts counter ask a chat assistant whether an item is on the shelf, and Claude answers by calling an inventory tool. The developer wants one working sequence in PHP that streams the request, collects the result and records how much output it used.

The Anthropic PHP SDK (v0.5.0+) covers it with `createStream` and `MessageAccumulator`, the class that builds a complete message from stream events. Here `$tools` holds the tool definitions:

```php
use Anthropic\Lib\Streaming\MessageAccumulator;

$stream = $client->messages->createStream(
    model: 'claude-opus-5-6',
    maxTokens: 64000,
    tools: $tools,
    messages: [['role' => 'user', 'content' => 'Check the stock level of item A-100']],
);

$accumulator = MessageAccumulator::forMessages();
foreach ($stream as $event) {
    $accumulator->accumulate($event);
}
if (!$accumulator->isComplete()) {
    throw new RuntimeException('The stream ended early');
}

$message = $accumulator->message();
echo $message->usage->outputTokens, "\n";
```

`$message` carries parsed tool input. Invalid JSON input arrives empty, so it needs validating before the inventory tool runs.